For a workload dominated by cached input, the base input price is an incomplete guide to cost. Ten percent of $2 is $0.20 per million tokens, the prompt cache read price on Claude Sonnet 5. Five percent of the same $2 is $0.10, which is what Claude Sonnet 5.6 works out to. The 5% rate also covers Claude Sonnet 5.5, Opus 5.6, and Opus 5.5, while Claude Fable 5.2, Fable 5.1, Mythos 5.2, and Mythos 5.1 pay 2.5% of their base input price.